**Q: Testing our Git server for the Claude Desktop older-servers change, and this gives me `Cipher is (NONE)`. What do I fix?**

```bash
openssl s_client -connect git.example.com:443 \
  -cipher ECDHE+AESGCM -groups P-256:P-384:P-521 \
  </dev/null 2>&1 | grep -E 'Cipher is|sigalg'
```

First confirm that the port is right and that no firewall or proxy blocks the connection. Then, on the server, turn on ECDHE cipher suites that use AES-GCM, and turn on the P-384 curve. Keep the server's current cipher suites turned on too. Look at the certificate as well: if it has a DSA key, replace it with an ECDSA or RSA certificate. Rerun the command after each change. These steps apply to Claude for Government and Claude Desktop on third-party (3P).